**Q: Thread history, live thread stream, attached resources: is that three separate permissions on Claude Platform on AWS?**

It's one. Every read beneath a Claude Managed Agents session is authorized by the AWS IAM action `aws-external-anthropic:GetSession`. These routes fall under it:

- `GET /v1/sessions/{id}/events` and `GET /v1/sessions/{id}/events/stream`
- `GET /v1/sessions/{id}/resources` and `GET /v1/sessions/{id}/resources/{id}`
- `GET /v1/sessions/{id}/threads` and `GET /v1/sessions/{id}/threads/{id}`
- `GET /v1/sessions/{id}/threads/{id}/events` and `GET /v1/sessions/{id}/threads/{id}/stream`

Listing a session's threads or resources therefore needs `GetSession` rather than `ListSessions`, which maps to `GET /v1/sessions`. In CloudTrail, all eight routes have the Data event type.